**Q: My understanding is that if someone hand-approves a rule on a running sandbox, the openshell-policy quickstart doesn't notice right away. True?**

Yes. In this claude-quickstarts reference for Claude Managed Agents on NVIDIA OpenShell, drift waits for the next work item. A rule approved by hand, a narrowed ceiling (the signed file capping an agent kind's network access) or a changed gateway setting is noticed only when a session's next work item arrives. The architecture document lists this as an open point and suggests a way to close it. The reviewer loop already lists every sandbox, so it could prove each sandbox whose policy revision changed and stop the ones that fall outside the ceiling.